Two separate steps stand between a Team or Enterprise organization and cross-tool searching in Claude. First, an Owner finishes a one-time initial setup and decides which apps the search project connects to; until that happens, other members cannot use it. Second, every member signs in to the connected apps individually before searching them. The feature itself does not need to be switched on, because Admin settings have it on by default for these plans. This is how access works for enterprise search, the "Ask Your Org" project.